**Where does the value for `TUNNEL_TOKEN` come from?**

That depends on how you installed the Claude Platform MCP tunnel stack (research preview) with Docker Compose. In the programmatic-access flow, where the setup component authenticates through Workload Identity Federation, the token sits in a file in the deployment directory:

```bash
export TUNNEL_TOKEN=$(sudo cat data/tunnel-token)
```

In the manual flow, which has no `setup` service, the value is the token you copied from the Claude Console. To get it, open the tunnel detail page, click the eye icon beside **Token** to fetch it, and use the copy icon:

```bash
export TUNNEL_TOKEN='eyJ...'
```

Both flows pass the variable from the host environment to Compose.